**Q: We built our app with Expo and keep React Native fairly current. I'm assuming the Zoom Meeting SDK wrapper will drop right in. Is that correct?**

No, that assumption fails on Expo and may fail on your React Native version too. The React Native setup guide in the Meeting SDK skill of the partner-built Zoom plugin (in anthropics/knowledge-work-plugins on GitHub) says that Expo is currently not supported by `@zoom/meetingsdk-react-native`. It also says that React Native support is currently documented up to version `0.75.4`. If your project runs a React Native release newer than `0.75.4`, it sits outside the documented range. The guide frames both points as support boundaries to respect, and it describes them as the current state.